Validated approaches are what Claude Academy's AI Fluency for Small Businesses course tells owners to build when using AI, as opposed to relying on blind trust. The method is to document what works so that you can replicate it next time. The advice appears as a key takeaway of the lesson on the Delegation-Diligence loop, in which you decide what to hand to AI and then verify and own the result.